An online marketplace runs a product-description agent in one container per seller session. The first prototype reused the host's credential inside each container, since that made authentication work straight away.

That credential is the environment key, `ANTHROPIC_ENVIRONMENT_KEY`, which a poller uses to claim work in self-hosted Claude Managed Agents (beta). It gives access to every session in the environment. The agent's commands can read the environment variables of the worker process in the sandbox, so a key placed there is readable from any one seller's session.

The key stays on the host with the poller. The container gets the `secret` of the claimed work item, which Anthropic issues for that session, under the name `ANTHROPIC_WORK_SECRET`. The worker authenticates with it. A launcher forwards the secret and never the environment key or the developer's API key.